# Lookup Guide: Finding the Right Attribute of an Anthropic Vault Credential

The `anthropic_beta_vault_credential` data source in the Anthropic Terraform provider (public beta) returns read-only attributes at several depths. This guide starts from a question and points to the attribute that answers it.

## Questions about identity and history

These are answered at the top level.

- For the credential's unique identifier, read `id`. For a name that a person can read, use `display_name`.
- Arbitrary key-value metadata attached to the credential is in `metadata`, a Map of String.
- `created_at` and `updated_at` are RFC 3339 timestamps.
- To learn whether the credential is archived, check `archived_at`. A null value means that it is not archived, and otherwise the value tells when archiving happened.

## Questions about authentication

Begin at `auth`, the authentication configuration, and follow one of its three nested attributes.

**Follow `environment_variable`** to see which part of an outbound request receives the secret. Under `auth.environment_variable.injection_location`, the Boolean `body` says whether the placeholder is substituted in the request body, and the Boolean `header` says whether it is substituted in request header values.

**Follow `mcp_oauth`** for OAuth details, including token refresh. Its deepest level is `auth.mcp_oauth.refresh.token_endpoint_auth`, where the nested attributes are `client_secret_basic`, `client_secret_post` and `none`. All three are empty of fields, so no further value can be read beneath them.

**Follow `static_bearer`** for the shortest branch. It exposes just `mcp_server_url`, a String marked Sensitive that holds the URL of the MCP server the credential authenticates against.